A bakery owner thinks her promo clip looks dull and plans to request several versions and choose the nicest. Thariq Shihipar of Anthropic tried that approach and dropped it. In "A field guide to Claude Fable 5: Finding your unknowns" (July 6, 2026), he recalls that the Claude Fable launch video looked a bit muted. He knew the cause was color grading, though he didn't really know what color grading was. His first attempt was to get Claude to make a few variations to pick from. He then realized he didn't know what "good" looked like in color grading. Instead, he asked Claude to teach him about the subject to discover his unknowns, the gaps in what he knew. The baker could likewise ask for the lesson before asking for options.